A delivery date in a furniture importer's shipment sheet looks different from what the logistics planner remembers, and she wants to see how that one entry has changed, along with an overview of the sheet as it stands. Since the sheet is in Smartsheet, she can put the question to Claude through the Smartsheet connector, which has three tools for reading sheet information and history. The tool for a cell's history is `get_cell_history`, which fits her question about the date. An overview comes from `get_sheet_summary`, and `get_sheet_version` retrieves the sheet's version. She asks in conversation, the way the connector's Claude marketplace listing describes working with Smartsheet data, rather than hunting through the sheet herself.